User-scope memory files in Claude Code, such as `~/.claude/CLAUDE.md` and `~/.claude/rules/`, are files you wrote yourself. Claude Code loads their `@path` imports without the external-import approval dialog, the prompt shown for project-level imports that resolve outside the working directory, and trusts them like the rest of your personal configuration. Cowork sessions on your desktop are the exception to this treatment.